**Tokens that vanish into delegated work**

Rafael's migration agent hands parts of a large repository to helper agents. His token report barely moves between small and large jobs, while the estimated cost climbs steeply.

The two numbers count different things. In the Claude Agent SDK, helper agents are called subagents, and the three result-level fields treat them differently:

| Field | Subagent activity |
| - | - |
| `usage` | Excluded; counts only the top-level agent loop |
| `total_cost_usd` | Included alongside the top-level loop |
| `modelUsage` / `model_usage` | Included, broken down by model |

Rafael's report read `usage`, which undercounts as soon as nesting occurs, because tokens consumed inside subagents are not added. For whole-tree token accounting he switches to `modelUsage` in TypeScript, or `model_usage` in Python, which also shows how the usage splits across models. The cost fields remain client-side estimates.